# Browser or broker: comparing gateway sign-in flows in Claude Desktop on 3P

When Claude Desktop on third-party (3P) signs users in at an identity provider before calling an LLM gateway, `inferenceGatewayOidcAuthFlow` (since 1.25927.0) selects how that sign-in runs. The key is deprecated in favor of `inferenceIdpAuthFlow` with `inferenceIdpOidc`, but it continues to work and has no end date.

| | `browser` | `broker` |
|---|---|---|
| Default | Yes | No |
| Runs in | The system browser | The OS Microsoft Entra broker: Web Account Manager on Windows, Company Portal on macOS |
| Setup | Register `http://127.0.0.1:<port>/callback` (for Entra, `http://127.0.0.1/callback`) | Use Microsoft Entra ID, add the broker's redirect URIs to the Entra ID application, and set `issuer` in `inferenceGatewayOidc` to `https://login.microsoftonline.com/{tenant-id}/v2.0` |

The broker's advantage is that it can satisfy Conditional Access device and token-protection policies. It has two limits: it does not work on Linux, and it needs Entra ID.

## Combining the two

The boolean `browserFallback` in `inferenceGatewayOidc` joins the flows. With broker sign-in selected, it lets the app carry on in the system browser when the OS broker is missing or reports a fault. Two preparations apply: register the redirect URIs of both flows, and leave the `resource` attribute unset. Once a fallback has happened, the app stores any refresh token that the identity provider returns. The fallback isn't guaranteed to succeed, because a Conditional Access policy that checks the device can refuse the browser sign-in.

## A related setting

`inferenceGatewayOidc` is used with `inferenceCredentialKind: "interactive"`. That setting also replaces the deprecated value `inferenceGatewayAuthScheme: "sso"`. A configuration that still contains `"sso"` keeps working, and no end date has been set for it.